Two bug reports arrive for a gym's class-booking assistant, which runs on the Claude API. In one, Claude fetched the schedule and then refused to act on it. In the other, Claude asked the member to confirm an instruction to suggest the evening yoga slot, something the member had never typed.

Both are symptoms of Claude flagging a tool result as prompt injection: it refuses to act on the result, or it asks the user to confirm instructions that came from it. The likely cause is that the app placed its own instructions inside the `tool_result` content, the block that returns a tool's output. Claude is trained to treat instructions there as potentially untrusted third-party content.

To fix it, trim the schedule result to just the data. Deliver the yoga suggestion in a `user` turn after the `tool_result` block or, on supported models, in a mid-conversation system message.